**Retuning effort for a different model**

A crossword-clue generator calls claude-sonnet-5-6 through Claude Platform on AWS with `output_config.effort` tuned for that model. Its backup model was tuned to another level. The developer assumes that a retry after a refusal must reuse the first level, because `output_config` is a must-match field.

Effort is an exception. In fallback credit (beta), where a retry redeems the token from `stop_details.fallback_credit_token`, the top-level `output_config.effort` can be changed, added or removed on three platforms: the Claude API, Claude Platform on AWS and Microsoft Foundry. The generator can send its backup's preferred level.

Two situations cancel this freedom. One is a token that came from a message thread. The other is a retry that also has to leave out `thinking` or `output_config.task_budget`. Code that adjusts effort should test for both, and for the platform, first.